**Sessions failing after an image update**

The morning after build engineer Hiro published a new runner image, a dozen sessions needed a second runner. His team uses Claude Code self-hosted environments (public beta on Team and Enterprise plans), where a runner clones the session's repository and spawns Claude Code, and an orchestrator starts runners on demand through a `spawn-runner` hook.

Hiro's hook logs `CLAUDE_RUNNER_SPAWN_REASON`, which requires Claude Code v2.1.318 or later on the orchestrator. Every affected request shows `runner_reported_failure`. This value means the previous runner reported that the session failed on it, for example during checkout. The place to look is that previous runner's log. When many sessions get the value, as here, the image and the repository setup are what to check, so Hiro reads one failed runner's log and then reviews what changed in the image.